An elevator-maintenance firm keeps its work-order summarizer on Microsoft Foundry (hosted on Azure). A developer wants routine tickets handled quickly and cheaply, and had penciled in Claude Opus 5.6.

The control for this is the effort parameter, `output_config.effort` on a Messages API request, where `low` suits simple or speed-sensitive tasks. The model choice has to change, though. Microsoft Foundry (hosted on Azure) has the shortest effort list of any platform, seven models on the Messages API:

- Claude Opus 5.5, Claude Opus 5 and Claude Opus 4.8
- Claude Sonnet 5.6, Claude Sonnet 5.5 and Claude Sonnet 5
- Claude Haiku 5.5

Claude Opus 5.6 is missing, as are Claude Opus 4.7, Opus 4.6, Opus 4.5 and Sonnet 4.6. No Claude Fable or Claude Mythos model appears either. Claude Opus 5.5 with `output_config={"effort": "low"}` in the Python SDK is a supported pairing.